**Case study: two failed runs of a Terraform job on GitHub Actions**

A platform team used the Anthropic Terraform provider (beta) on the Claude API to manage service accounts and federation rules from a GitHub Actions workflow. Workload Identity Federation, which gives the job an access token in return for an identity token, supplied the credential.

*First failure.* The workflow exported `ANTHROPIC_FEDERATION_RULE_ID` and the other federation environment variables, and `terraform apply` failed. The cause is that `terraform apply` connects twice, while on GitHub Actions the API by default accepts a given identity token only once. A federation profile avoids the problem because it saves the access token for the second connection. The team removed the variables, created a profile and selected it with `ANTHROPIC_PROFILE`, which is the recommended arrangement for any pipeline.

*Second failure.* The next plan stopped with an error when it reached the service account resources. One engineer took the error to mean that the resources had been deleted and proposed `terraform state rm`. That reading was wrong. The profile lacked the `org:admin` scope, and a login or federation profile without it can't see service account or federation resources, so a plan, apply or destroy that touches them stops and leaves them in state.

*Resolution.* The team left the state alone and changed the credential. A pipeline that manages organization resources uses a federation rule with the `org:admin` scope, targeting a service account whose `organization_role` is `admin`. Only the Claude Console can create such a rule, so they made it there. With that credential behind the provider block, they planned again. Had any of the resources really been gone, the plan would have proposed to create them.